If a directory is still sitting in your repository after you deleted a Claude Code background session, and the session's branch and its commits are still there too, check whether the directory has lost its `.git` file. Claude creates such directories as git worktrees, isolated checkouts for a session's edits. Neither agent view (the research-preview screen opened with `claude agents`) nor `claude rm` clears a Claude-created worktree directory inside the repository once its `.git` file is gone. You remove the directory yourself, and the branch with its commits stays.